# Troubleshooting: Getting Clean SQL out of a Claude Response

This entry applies to Python code that calls `claude-opus-5-5` through `client.messages.create` in the `anthropic` SDK and expects a runnable SQL statement back. The fixes are the ones used in the Claude Cookbook notebook "How to make SQL queries with Claude". In the snippets, `response` is the object that the call returns.

**Symptom: the first content block is not the query.**
Code that indexes `response.content[0]` assumes the text comes first. A Messages API response may begin with a thinking block instead. Look the block up by its type:

```python
sql = next(block.text for block in response.content if block.type == "text").strip()
```

**Symptom: the reply contains more than SQL.**
Check whether the prompt asks for the statement alone. The notebook's wording supplies the schema at the top, states two output rules, and ends on the question:

```python
prompt = f"""Here is the schema for a database:
{schema}
Given this schema, can you output a SQL query to answer the following question? Only output the SQL query and nothing else. Do not wrap it in a code block.
Question: {query}
"""
```

**Symptom: the SQL arrives between triple backticks.**
Those backticks are a Markdown code fence. `claude-opus-5-5` might add one despite the instruction "Do not wrap it in a code block", so keep the instruction and also clean the string before running it:

````python
sql = sql.removeprefix("```sql").removeprefix("```").removesuffix("```").strip()
````

The chain drops an opening fence labeled `sql`, then an unlabeled opening fence, then the closing fence, and finally the surrounding whitespace. A statement with no fence passes through unchanged.